Running the tests of the Anthropic SDK for Python takes a preparatory step, because most of them need a mock server set up against the OpenAPI spec. A contributor to anthropic-sdk-python therefore uses two scripts, one for the server and one for the tests:

```sh
$ ./scripts/mock
$ ./scripts/test
```

For that mock server, the repository's CONTRIBUTING.md links to steady, at github.com/dgellow/steady.